The `smb-onboard` checklist in Anthropic's Small Business plugin fixes when the prove-value recipe, the first real run for the owner, takes place. Claude runs it immediately after the first connector is live and does not wait for the second. If connectors are already active at session start, Claude runs the recipe matched to the owner's primary headache before beginning the interview.